A cautious of-counsel attorney, new to working with Claude, worries that a mistyped command could alter his client files before he notices. The `matter-workspace` skill in the corporate-legal plugin of Anthropic's claude-for-legal repository includes a step for this. After Claude dispatches on the subcommand given to `/corporate-legal:matter-workspace`, the last instruction reads: "Show the user what changed and confirm before writing." The subcommands that write include `new`, which creates `matter.md`, `history.md` and `notes.md` for a matter; `switch` and `none`, which edit the `Active matter:` line in the practice-level CLAUDE.md; and `close`, which moves a matter's folder into `matters/_archived/`. In each case Claude is told to present the change and wait for his confirmation, which gives him the chance to catch a wrong matter name.